**Which threads run a `thenApply` callback on a Claude API call**

If you chain `thenApply` onto the future of an async call in the Anthropic Java SDK while the call is still pending, your callback runs, once the call completes, on the executor that started the request and processed its response. Your code therefore shares that executor with the client's own async work. The SDK calls it the completion executor, and every client has one.